**What counts as passing the final confirmation run?**

*For the last check of my cheaper Claude API configuration (model, prompt and effort together), is "cheaper with a similar score" the bar?*

That covers only two of three gates, and all three must pass. In an eval-driven cost search, the joint confirm is judged on these:

1. **Quality band:** the held-out score stays within a named band of the incumbent, the configuration being replaced.
2. **Cost margin:** the candidate is strictly cheaper beyond a registered margin, at the stated pricing basis.
3. **Mechanism:** the predicted cause appears in the measurements. An edit meant to remove duplicate lookups must show fewer tool calls, not only a lower bill.

Register the gates before the run fires, and run it on held-out cases if any exist.